**Keys and reviewers side by side: EFS and Anthropic-managed storage on Claude Platform**

Who holds the encryption key and who looks at flagged cases are separate questions from where data is stored. The table sets them out for Enterprise Frontier Safeguards (EFS), the beta Zero Data Retention offering for eligible organizations, and for Anthropic-managed storage, the default.

| Question | EFS | Anthropic-managed storage |
|---|---|---|
| Where is Sealed Safety Data kept? | Your bucket, in your cloud account | Anthropic-managed storage |
| Which key encrypts it? | Your key (recommended) or an Anthropic-managed key | An Anthropic-managed key or your key |
| Who reviews Safety Cases? | Your team | A small, specialized team at Anthropic, or your team |

Sealed Safety Data means prompts, responses, and model reasoning, encrypted in Anthropic's format. Safety Cases are the cases that Anthropic's automated safety monitoring flags.

"Your key" is a customer-managed key, one that lives in your own key management service. It appears in both columns because it works with EFS and with Anthropic-managed storage alike.

The choices in the right-hand column come from Enterprise Data Controls, which offers two options on Anthropic-managed storage. The first is the customer-managed key. The second is turning off Anthropic Human Review. Each of them can turn on Access Transparency, so plan for that whichever you pick.

In the EFS column, review isn't a setting: Anthropic Human Review is always off. Selecting either Enterprise Data Controls option doesn't put a workspace on EFS, which requires your own bucket. EFS is also not HIPAA-eligible and isn't covered by a Business Associate Agreement, so keep protected health information out of EFS workspaces.